While a translation agency's assistant localizes a 200-page manual, a project manager asks which languages were ordered. The response from `claude-opus-5-5` answers the question and stops with `end_turn`, and the developer files it as a bug because the job hasn't finished.

Nothing is broken. The app uses async tools on the Claude Messages API, where a slow custom tool call first gets a `tool_result` with `status: "running"` and receives its outcome later. The wait tool (`wait_20261101`) is meant for moments when Claude has nothing else to do or say. When there is something to say, such as a report or an answer to the user, Claude can say it and end its turn without calling `wait`.

The tool loop must therefore keep going after `end_turn` while a call is still running. Once the translation finishes, the application sends its result in a new `user` message.